**`applies_to_all_workspaces` (Update Federation Rule)**

`applies_to_all_workspaces` is an optional boolean body parameter of the Claude API's Update Federation Rule endpoint. When true, it enables the workload identity federation rule for every workspace in the organization, including workspaces created later. Setting it to `false` is rejected with 400 if no workspace would remain enabled. A rule with only a legacy `workspace_id` binding continues to mint tokens.

```json
{
  "applies_to_all_workspaces": true
}
```